Writing **Policy for new workspaces** should come after your cloud resources are in place. In Enterprise Frontier Safeguards (EFS, beta on Claude Platform), this organization-wide policy can require a storage bucket or an encryption key. Add the bucket or register the key first, and only then require it. Otherwise no one in the organization can create a workspace that keeps Sealed Safety Data, which is the prompts, responses and model reasoning encrypted in Anthropic's format.